**Why `/model` shows only certain models**

When a developer types `/model` in terminal Claude Code and sees only the organization's models, the choice comes from the **Model list** that an administrator maintains in the Enterprise Admin Console, on the **Connection** page of **Desktop 3P**. Anything off that list is unavailable to pick. If effort on a model won't go past a certain level, the entry's **Max effort** is capping it. The model that answers to a tier name, such as `--model haiku`, is the one whose entry carries that **Tier alias**.